Maleval is the proprietary system that handles core malware detection at the cybersecurity company Stairwell. Claude works alongside it: Anthropic's Stairwell case study says Claude enhances the platform's ability to process and explain security threats. Claude analyzes programs and files collected from customer systems, which helps identify potentially malicious software that traditional security tools might miss.